`work.data.type` has to be inspected only by an orchestrator that dispatches containers itself for a self-hosted Claude Managed Agents environment. Such code skips any polled item whose type is something other than `"session"`, as in this line from a Python polling loop:

```python
if work.data.type != "session":
    continue
```

The SDK worker method `handle_item`, which services one already-claimed work item, has the same check built in, so a loop that hands every item straight to it needs no filter.